A bioinformatics developer writes analysis pipelines in Claude Code and wants to look up the published methods behind them without leaving the terminal. He already knows that Wiley's Scholar Gateway (Beta) can search peer-reviewed Wiley literature, and he wants it available in his coding sessions.

Claude Code picks up Scholar Gateway from the Claude account. He first connects it in Claude: Settings > Connectors, then "Connect", then authentication with his Wiley account. Next he signs in to Claude Code with that same Claude account. If Claude Code is signed in to a different one, this command switches accounts:

```
/login
```

After signing in he restarts Claude Code. Running `/mcp` then lets him check that the connector appears in the claude.ai section of the list. A Wiley subscription that allows AI access is required.